Would the company prefer that a regulator learn of a feature directly from it, or from a headline? That question is one of three raised when a regulator is actively interested in the feature's space. The other two ask which regulator is involved, along with its recent statements or actions, and how the feature would appear in that regulator's eyes. Without active regulator interest, this part is left out altogether. It is the regulatory landscape part of feature-risk-assessment, a `product-legal` skill in Anthropic's `claude-for-legal` repository.